**Starting a guard executable with no shell**

Claude Code starts a hook's program with no shell when the hook uses exec form, meaning `command` names the program and `args` lists its arguments. For a single `.exe` whose path has no `$`, this is the fix for `PowerShell started no program`. Change `"command": "\"C:\\Tools\\guard.exe\""` to `"command": "C:\\Tools\\guard.exe"`, and write `"args": []` if the program takes no arguments. Set `"onFailure": "block"` too, which requires v2.1.295 or later; otherwise a failing, missing, or timed-out program may let the call go ahead.